**Where each number in Anthropic's sublease cost estimate comes from**

Anthropic publishes an estimate for summarizing 1,000 sublease agreements, each 300,000 characters long, on the Claude API. Its figures fall into three groups.

**Measured figures.** Anthropic's example summarization prompt was run on one sample agreement. The request consumed about 105,000 input tokens on both Claude Opus 5.5 and Claude Haiku 5.5, a rate near 1 token per 2.8 characters. Output is listed at 6,200 tokens per summary for Opus 5.5 and 3,100 for Haiku 5.5, and both counts include thinking tokens.

**Derived figures.** The measured rate, applied to 300,000 characters, gives 108,000 input tokens per agreement. Multiplying by 1,000 documents and by each model's prices produces the totals:

| Model | Input | Output | Total |
| --- | --- | --- | --- |
| Claude Opus 5.5 | $432.00 | $124.00 | $556.00 USD |
| Claude Haiku 5.5, long-prompt prices (prompts over 100,000 tokens) | $54.00 | $7.75 | $61.75 USD |

**Borrowed figures.** Claude Opus 5.6 was not given a column. Opus 5.5 stands in for it, since each charges $4.00 USD per million input tokens and $20.00 USD per million output tokens. Equal prices do not promise equal token counts, which can differ between the two models.

The estimate has a known soft spot: output length shifts with the document and even between runs, so a real bill might land elsewhere. To replace these numbers with your own, summarize a few of your documents, price every response's token counts at the model's rates on the Pricing page, average the results, and multiply by the number of documents you hold.